During code review of a Claude integration, a line that estimates prompt size with a third-party tokenizer deserves a change request. Whether the code is Python or JavaScript, an estimate from `tiktoken`, `gpt-tokenizer` or a comparable package is wrong when applied to Claude. The reviewer can point the author to the Claude API's own token counting endpoint, `count_tokens`, which returns accurate counts when given the model ID planned for inference.